Daniel maintains build tooling, and his scripts already produce text on standard output. He wants that text to become an instruction for Claude's running cloud work, and he has been capturing it into a variable and fighting with shell quoting to pass it as an argument.

Claude Code accepts the message on stdin instead. When sending a follow-up to a cloud session, which is a Claude Code session running on cloud infrastructure, he can leave out the message argument and pipe the text in:

```bash
echo "your message" | claude -p --cloud <session-id>
```

The result is the same as `claude -p "your message" --cloud <session-id>`: the CLI queues a single message into the session and exits without waiting for a reply. The machine must be signed in with `claude auth login`.